Jobs in an insurance-quote service come off a queue that occasionally delivers the same job twice. One job gives the quoting assistant a flood-risk lookup tool in the middle of a conversation, and the developer has started writing a table to track which definitions were already sent.

For tools defined by value on the Claude API, resending is harmless. Under the beta `inline-tools-2026-09-15`, a tool is defined by appending a `role: "system"` message with a `tool_addition` block that carries the full entry in `definition`. If that definition is identical to the current tool of the same name, it changes nothing, so a retry can send it again.

The guarantee depends on the definition being identical. A different description or `input_schema` under the same name replaces the tool from that message on, so the retry should reuse the original definition.